Four tools make up the published tool list of a payroll connector on Claude's marketplace. One of them, `ZohoMCP_executeTool`, comes first, followed by `ZohoMCP_getFeatures`, `ZohoMCP_getSchema` and `ZohoMCP_listTools`. All four belong to the Zoho Payroll MCP connector, which its listing describes as enabling AI assistants to manage payroll processing and employee compensation in natural language.